**Q: I added `cache_control` to my Claude API request, ran it once, and it was barely faster. Isn't caching supposed to kick in right away?**

No, prompt caching needs two calls before you see a benefit. The first request carrying `"cache_control": {"type": "ephemeral"}` still processes every token and also writes those tokens to the cache, so its timing resembles an uncached call. Later requests with the same `cache_control` read from that entry, and those are the fast ones.

The Claude Cookbook prompt caching tutorial (August 14, 2024) measured this on `claude-sonnet-4-5` with a ~187,000-token book: 6.86s uncached, 5.96s for the cache-creating call, and 3.66s for the cache hit. Repeat your request and look at `cache_read_input_tokens` in the response's `usage`.